**Q: I've got a regular Claude API key in `ANTHROPIC_API_KEY`. Good enough to update Claude's Slack settings?**

The Claude Tag API (beta, Claude Enterprise only) calls for a different credential: an Enterprise Admin API key. Ask your organization's primary owner to create one.

Tell them which scopes you need. The key must have `read:claude_tag`. Since you plan to update settings, it also needs `write:claude_tag`, which is required for making changes.

The variable name can stay the same, because the official samples read the key from `ANTHROPIC_API_KEY`; put the admin key in it. Such a key belongs to the organization and keeps working after its creator leaves, so don't share it or check it into source control.